The `POST` method alone does not reveal which AWS IAM action a call needs on Claude Platform on AWS; the path decides. When the path ends in a resource ID, as in `POST /v1/user_profiles/{id}`, the call edits that resource and requires `UpdateUserProfile` rather than `CreateUserProfile`. The same pattern holds for a Claude Managed Agents agent (`POST /v1/agents/{id}`, action `UpdateAgent`), a workspace (`POST /v1/organizations/workspaces/{id}`, action `UpdateWorkspace`) and an external key (`POST /v1/organizations/external_keys/{id}`, action `UpdateKey`).